**Turning a `whsec_` value into an HMAC key**

`whsec_` is a prefix; the Inference hooks signing secret is whatever follows it. An AI security server, which answers Anthropic's verdict requests for a Claude Enterprise organization, strips the prefix and decodes the rest with standard base64, the alphabet that includes `+` and `/`. The signature in the `webhook-signature` header uses that alphabet as well. In Python:

```python
import base64

key = base64.b64decode(secret.removeprefix("whsec_"), validate=True)
```

Avoid URL-safe decoders, which yield wrong key bytes for any secret containing `+` or `/`, as most secrets do.